**Q: My understanding is that with Webex for Claude I can send Webex messages and share files from Claude without opening the Webex app. Correct?**

Yes. The Webex Suite MCP, which the Claude marketplace lists as Webex for Claude, lets you read or send messages and share or download files without opening Webex. Its messaging features go further than that: you can search across all your Webex spaces and messages, and you can create and manage spaces. Example requests on the listing include "What's the latest update in the launch-readiness space?" for catching up on a space, and "Create a new space called 'FY27 Planning'" for setting one up from inside Claude.